When an installed Claude Code plugin has lost its cache directory, repeating the install from your shell downloads it again. For a plugin already installed at the target scope, that shell command prints `Plugin "<name>@<marketplace>" is already installed (scope: user)` and returns exit code 0. This wording differs from the `already installed globally` refusal that `/plugin install` gives in a session. The command is `claude plugin install <name>@<marketplace>`.